Seeing and changing precisely what the model is told about its tools is, by its README's account, the point of a reference implementation such as computer-use-best-practices (anthropics/claude-quickstarts). For that reason its default is to spell out each tool itself and not depend on server-side defaults. The price is that requests lose coverage from the API's computer-use-specific safety classifiers. For the `computer` tool, the file containing the name, description and JSON schema is `computer_use/tools/computer.py`.